The resolved default configuration for a Managed Agents agent's tools can be read in Terraform from an attribute named `default_config`, which is typed as Attributes. Beside it is one other read-only attribute, the Attributes List `configs`. In Anthropic's Terraform provider, these two attributes together form the nested schema of `tools.agent_toolset_20260401` in the `anthropic_beta_agent` data source.